The deployment-orchestrator agent in the sample `enterprise-devops` plugin, an example in Anthropic's plugin-structure skill, uses three MCP servers, the same three that the plugin declares in its `.mcp.json` file. The `kubernetes` server is for deploying and managing containers. The `terraform` server provisions infrastructure, and the `github-actions` server triggers deployment pipelines. The agent file lists them under the heading MCP Integration.